A product designer watching a colleague start a new client setup expects a slick form to pop up for the client's name and wallet list. Instead, Claude asks its questions in ordinary chat text, and the designer asks why.

The `tres-onboarding` skill in the TRES Finance plugin for Claude Code asks for exactly that. While gathering context, presenting the roadmap and moving between steps, Claude is told not to use `show_widget`, HTML widgets, interactive forms, `AskUserQuestion` widgets or any other visualization tool. The stated reason is speed: "building a widget just to ask for a name and wallet list adds unnecessary latency."

The rule covers the kick-off and step transitions only. Visualizations are allowed later when individual sub-skills, the dedicated skills that handle each step, need them, for example balance validation dashboards or recon gap tables.